**ZAK versus OBF: two user tokens for Zoom Meeting SDK bots**

The Zoom plugin for Claude, a partner-built plugin in anthropics/knowledge-work-plugins, contrasts the ZAK (Zoom Access Key) token and the OBF (On-Behalf-Of) token in its bot-authentication reference.

| Aspect | ZAK | OBF |
|---|---|---|
| Must the user be in the meeting? | No | Yes |
| When the token's user leaves | Bot stays | Bot is immediately disconnected |
| Meetings covered | Any meeting | One specific meeting ID |
| Attribution | Generic authentication | A specific attending user |
| `ZoomMtg.join` field | `zak` | `obfToken` |

A single join can carry only one of the two fields, because they are mutually exclusive. Whichever is chosen sits beside the JWT `signature`, `sdkKey`, `meetingNumber`, `passWord` and `userName`.

Neither token replaces the JWT signature, which authenticates the app to the Meeting SDK. The reference lists the belief that JWT signatures are deprecated as a common mistake: only the JWT App Type is deprecated, and SDK apps continue to use signatures. A second listed mistake is assuming that a ZAK must come from a meeting participant. Any Zoom account's ZAK works, so one service account is enough.

The pre-February 2026 join flow shows the ZAK in its optional role. The bot generated a signature with role 0 (participant), fetched a ZAK only when the meeting admitted authenticated users alone, and then joined:

```javascript
const signature = await generateSignature(sdkKey, sdkSecret, meetingNumber, 0);

let zakToken = null;
if (meetingRequiresAuth) {
  zakToken = await getZAKToken(accessToken);
}

await ZoomMtg.join({
  signature: signature,
  sdkKey: sdkKey,
  meetingNumber: meetingNumber,
  passWord: password,
  userName: "Meeting Bot",
  zak: zakToken,  // Optional
});
```